A network engineer, Daniel, has just installed a gateway for his company's coding sessions and assumes that all their traffic now passes through it. With the self-hosted Agent Proxy for Claude Code, installing the program does not guarantee that. Anthropic's December 18, 2026 announcement of the beta warns that, without network rules limiting an organization's self-hosted runners to the proxy, Claude Code sessions can connect to other hosts directly. The proxy is a Linux program that sits between the sessions and the services they call, checking requests and adding credentials, and a direct connection to another host does not pass through it. If Daniel wants every session to go through the proxy, the restriction has to come from network rules that limit the runners to it.